**Pre-launch checklist for an application that runs Claude's bash commands**

Work through these items before releasing a Python application built on the Claude API's bash tool, the client tool through which Claude requests shell commands and the application runs them.

**Tool definition.** The `tools` entry should read `{"type": "bash_20250124", "name": "bash"}`. This is the current version and the right one for new integrations. No beta header is required, and it is accepted by every model from Claude Sonnet 3.7 (retired) onward, which covers all current Claude models.

**Credentials.** Verify that the shell starts without `ANTHROPIC_API_KEY`, `ANTHROPIC_AUTH_TOKEN` and `ANTHROPIC_IDENTITY_TOKEN`, so that Claude's commands cannot inherit them. One way is to launch bash with this argument list:

```python
["/usr/bin/env",
 "-u", "ANTHROPIC_API_KEY",
 "-u", "ANTHROPIC_AUTH_TOKEN",
 "-u", "ANTHROPIC_IDENTITY_TOKEN",
 "/bin/bash"]
```

**Hung commands.** A minimal session wrapper that only starts bash, writes commands and reads output has no deadline. Test with a command that never finishes, such as one waiting for input. A complete implementation kills the shell and each process it started, then restarts the session.

**Result pairing.** Count the bash `tool_use` blocks in a response and the `tool_result` blocks in the reply; the numbers must match. For a block named `content` and its output `result`, the shape is:

```python
{"type": "tool_result", "tool_use_id": content.id, "content": result}
```

When one response holds several `tool_use` blocks, their results travel together in the next `user` message, not in separate messages.

**Containment.** Check that command validation uses an allowlist, because a blocklist overlooks commands nobody thought of. Then confirm that the whole session runs in a container or a virtual machine, since validation is only a tripwire and isolation is the actual control.